**Write access without read access**

An aquarium offers visitors a Claude-based exhibit chatbot, and the bucket behind it sits in the aquarium's AWS account. A developer filling in an access table ticks "read" beside "write" out of habit for the role that delivers transcripts.

That tick is wrong. With Enterprise Frontier Safeguards (EFS) on Claude Platform, a customer-held Amazon S3 bucket stores transcripts under `transcripts/`. Anthropic reaches them through the IAM role `anthropic-efs-${RoleDigest}-transcripts`, which can write transcripts, list them and permanently delete them. Its policy contains no `s3:GetObject` grant, and the role cannot read a transcript.

The row for `anthropic-efs-${RoleDigest}-review` also gets an empty read cell for transcripts. The review role reads review cases and the customer's responses, but a transcript is beyond it as well.